# How the starting credential decides where session usage is reported

Every session in Claude Managed Agents (beta) adds to its organization's totals. In the Claude Console, those totals appear on the Usage page (`platform.claude.com/spending/api-usage`) and the Cost page (`platform.claude.com/spending/cost`). Dividing the totals can mean asking what did the work or asking which account the work is reported under.

The first question concerns agents and sessions. On the Usage page, choosing **Agent** under **Group by** splits token usage per agent. The Usage and Cost Analytics API gives a breakdown by agent when grouped by `agent_id` and by session when grouped by `session_id`.

The second question goes to the usage report of the legacy Usage and Cost API, and its answer depends on how the session began. There are four cases, which fall into two groups:

1. A member starts the session in the Console.
2. A member uses a personal key scoped to a single workspace.
3. The session is started with a workspace key.
4. A deployment starts the session.

In cases 1 and 2, grouping the report by `account_id` yields the ID of the member who started the session. In cases 3 and 4, `account_id` is `null`, and so is `api_key_id`. That usage is found by grouping on `service_account_id`, which holds an ID beginning with `svac_`. It identifies an Anthropic-managed service account; Anthropic creates one such account in each workspace where sessions run.

A script that groups only by `account_id` therefore can't name an account for deployment or workspace-key sessions and needs the `service_account_id` grouping for them.